**One cap, many threads: session budgets in multiagent sessions**

Claude Managed Agents (beta) lets you attach a session budget when a session is created. The budget is a hard spend ceiling measured against the session's list cost, meaning everything the session consumes priced at public list rates. When the session is a multiagent session, with work spread over several threads, that one ceiling covers all of them. You cannot give an individual thread its own cap.

Sharing a cap does not mean sharing a price. Each thread's usage is priced according to the model that actually served that thread, so two threads on different models draw down the common budget at their own rates. Consultations with the advisor, which is set in the agent's multiagent configuration, are charged to the same budget at the advisor model's rates.

Threads do not all stop at the same instant when the shared cap is reached. They pause independently, so it is normal to see one thread paused at `budget_reached` while another is still finishing the request it had in flight.

The session-level report follows a priority rule. Suppose thread A is waiting on `requires_action` and thread B is paused at `budget_reached`. The session reports `requires_action`, because a pending ask outranks the cap. Thread A's request still needs your answer, and the budget lets that answer through: it is a settle event, one that settles work already in progress instead of starting new work. The settle events are `user.tool_confirmation`, `user.tool_result`, `user.custom_tool_result` and `user.interrupt`.